Content that runs past the limits of a fixed page gets cut off, which is why Claude is told to budget a page's height before writing it. Spare height has a set destination: a writing space or grid at the end of a page extends to the bottom margin, enlarging the area someone writes in and never a header. Page breaks happen only when the next task or section won't fit or where the content file `lesson.json` calls for one. Anthropic's `k12-lesson-plan-creation` skill (repository anthropics/k12-teacher-skills) gives these layout rules in `rendering/claude-artifact.md`.